**Code review notes: `ReviewRolePolicy` in the EFS customer-held bucket template**

Reviewer and author are going through the policy attached to `anthropic-efs-${RoleDigest}-review`, the IAM role that Anthropic uses for review files in a customer's Amazon S3 bucket under Enterprise Frontier Safeguards (EFS) on Claude Platform.

```yaml
- Sid: ReviewCreatesSummariesAndNotices
  Effect: Allow
  Action: s3:PutObject
  Resource:
    - Fn::Sub: "${RetentionBucket.Arn}/review-summaries/*"
    - Fn::Sub: "${RetentionBucket.Arn}/review-notices/*"
  Condition:
    StringEquals:
      s3:x-amz-server-side-encryption: aws:kms
      s3:x-amz-server-side-encryption-aws-kms-key-id: {"Fn::GetAtt": [RetentionKey, Arn]}
    "Null":
      s3:if-none-match: "false"
    StringNotEquals:
      aws:SourceIdentity: anthropic-efs-review-removal
```

**Note 1: the write conditions.** A summary or notice must request SSE-KMS (`aws:kms`), name the stack's key by ARN and carry `If-None-Match`. The sibling statement for `review-cases/*` has the same encryption conditions and no `If-None-Match` condition.

**Note 2: `StringNotEquals`.** A source identity names a session's job. This line shuts out `anthropic-efs-review-removal`, the only identity in the role that can delete. Its S3 actions are limited to listing and permanently deleting versions under `review-cases/*`, `review-summaries/*` and `review-notices/*`, and only Anthropic's `anthropic-review-broker-cases` and `anthropic-review-broker-aws` may assume the role with it. `anthropic-efs-review-cases` and `anthropic-efs-review-responses` each hold all the other grants.

**Note 3: overall reach.** The role writes, reads and lists cases, writes summaries and notices, and reads and lists the customer's responses in `review-responses/`. Writing, changing or deleting a response is outside it, and so is reading a transcript.

**Note 4: key use.** `EncryptAndDecryptThroughS3` allows `kms:GenerateDataKey` and `kms:Decrypt` only when `kms:ViaService` equals `s3.${AWS::Region}.${AWS::URLSuffix}`, meaning through S3 in the stack's region. The verify and transcripts roles have the identical statement.